**My loop assumes Claude always calls the wait tool while a job runs. Safe assumption?**

Handle a second case as well. During a running async tool call on the Claude Messages API, a supported model such as Claude Opus 5.6 has two ways to pause. One is the wait tool, which it calls when there's nothing else to do or say until a result comes in. Your application declares that tool in `tools` and is responsible for answering it. The other is to end its turn, for example, in order to answer the user.

Neither path closes the slow call. It keeps running until its outcome arrives in a later message, so your loop should continue tracking the job and deliver the result whichever way the pause happened.